# Design note: one writer for Claude Tag Bundle Plugin lists

**Context.** Our team keeps the intended Plugin list for each Claude Tag Bundle in a repository, and a job applies those lists with Update Bundle Plugins, a beta organization method of the Claude API. The lists matter because a Bundle's Plugins load in the sessions that can use that Bundle.

**Decision 1: a single job sends all updates, one at a time per Bundle.** Each request replaces the Bundle's full list, and of two updates the later one wins. Two jobs writing to the same Bundle would leave whichever list came last, and the sessions using that Bundle would load Plugins from that list. Ordering the writes ourselves makes the final state predictable.

**Decision 2: Bundles managed in claude.ai are excluded.** Some Bundles are managed there, and the endpoint answers an update of one with HTTP 400. The job keeps these Bundles out of its input instead of sending requests that fail.

**Decision 3: 403 and 409 responses stop the run and alert a person.** This is our own policy. The alert quotes the endpoint's error code, which for HTTP 403 can be any of these:

- `api_key_scope_missing`
- `claude_tag_writes_not_enabled`
- `compliance_configuration_restricted`
- `organization_level_scoped_api_key_required`
- `remote_sessions_not_enabled`

For HTTP 409 the endpoint's code is `slack_channel_set_up_settings_conflict`.

**Consequence.** People change a Bundle's Plugins by editing the repository. A direct API call made between runs is overwritten by the job's next update to that Bundle, since the job's request is then the later one.